Something looked inconsistent to Tomasz, who writes tooling for a translation agency. When he listed the saved notes in a store, their text was empty. When he fetched one of those same notes by its ID, the text was there. He suspected a bug.

The behavior comes from the defaults of the `view` query parameter on the Claude API's beta memory endpoints. This parameter governs whether a memory in the response carries its `content`. On retrieve operations it defaults to `full`, so Retrieve a Memory (`GET /v1/memory_stores/{memory_store_id}/memories/{memory_id}`) includes the text without being asked. On list, create, and update operations it defaults to `basic`, under which `content` is `null`.

Tomasz can fetch a note individually to read it, or pass `view=full` on the list call. With `full`, list operations return at most 20 items per page.